48 confirmed findings on one run and 52 on the next: that variation in a security scan of osCommerce is why the code-modernization plugin's README asks readers to treat its trial numbers as typical rather than exact. Those trials were headless runs on public codebases during the development of this Claude Code plugin, with the tester standing in wherever a human decision was required. The test machine had limits, refusing to execute freshly compiled programs and refusing installs from its package index, and some runs ended early as a result. In those cases the plugin reported the limit instead of working around it.